After looking up free spaces, a parking-garage app's backend holds `{"level": 2, "free": 14}` and must hand it to the model. The developer's first draft labels the answer with the garage's own ticket number, which has no link to the model's request.

On the Claude API, tool output goes back in a `tool_result` block with three fields. `"type"` is `"tool_result"`. `"tool_use_id"` copies the `id` of the `tool_use` block, the tool call being answered, and it must match. `"content"` holds the output. Anthropic's Python tutorial, which runs its agentic loop on `claude-opus-5-6`, serializes a dict with `json.dumps(result)`:

```python
result = {"level": 2, "free": 14}
messages.append({
    "role": "user",
    "content": [
        {
            "type": "tool_result",
            "tool_use_id": tool_use.id,
            "content": json.dumps(result),
        }
    ],
})
```

The block travels in a user message, and `tool_use` is the block found in the previous response's `content`.